**Worked example: a team plans its move off Zoom Video SDK 2.5.0 for macOS**

Suppose a team maintains a Mac desktop app built on the Zoom Video SDK and wants to adopt a later version. A developer opens the macOS versioning and compatibility reference in the partner-built Zoom plugin for Claude, part of the anthropics/knowledge-work-plugins repository, and compares it with the project.

She begins with the version. The reference records that it examined `zoom-video-sdk-macos-2.5.0.zip`, whose internal version file reads `v2.5.0 (75746)`. The team's copy shows the same string, so she knows that the app's current package is the one the notes describe.

Next she goes through the SDK calls that the app makes. The plugin's reference advises tracking deprecated APIs (those marked as no longer recommended) from the reference pages before jumping versions, so she checks the app's calls against those pages while the old SDK is still in place.

During that review a colleague points to extra symbols in the framework bundle and suggests trying a few. She declines, citing the reference's warning that large framework bundles may include unrelated symbols and its advice to keep the app's surface area minimal.

Another colleague proposes changing the signing configuration partway through the current release. The reference advises that desktop framework integration and signing settings stay stable per release, so the team leaves them as they are.

Once the newer SDK is installed, the developer carries out the post-upgrade checks that the reference names. She revalidates framework linkage, confirming that the app links correctly against the SDK's frameworks, and she revalidates the app entitlements, the permissions declared for the signed app.